The Confluence Cloud REST API has no diff endpoint, according to the reference in the confluence-api skill of Anthropic's claude-tag-plugins repository. Comparing two versions means fetching both of them and diffing the bodies client-side. For a page, each historical version, with its body, is available from the endpoint below, called once for each of the two version numbers.

```
GET /api/v2/pages/{id}/versions/{versionNumber}
```